**Deadline's tomorrow. Am I allowed to merge a Claude API latency tweak nobody has quality-tested, and what do I write in the commit?**

Whether to ship it is your decision, and `/claude-api latency-optimize` will make the diff if you ask. What should not get lost is the label "quality not checked". It belongs on the diff, in the report and in any commit message, so the next reader knows that no eval confirmed the answers held up.

Be equally strict about numbers. Don't write "saves 3 seconds" unless you measured that, timing the current setup beside the change on the same tasks and from the same client. Even with a measured drop, avoid calling the change a win until an eval shows that quality held.